**Q: I already chat with Claude all day. Isn't that the same thing as "working agentically"?**

They are different, as the Claude Academy course AI Fluency for Scientists (beta) explains it. In a chat, you direct each step, so the AI saves you time only while you are there. Working agentically means handing over a whole workflow and knowing how to check whether you can trust the result.

The course covers this in its section Learn to work agentically. By the end of it, you have a tested skill that does part of your work the way you would do it, along with an agent that reports on your field every week.